A wedding seating planner is hardening the page where couples allow Claude to access their account through its connector. Today the allow control is a plain link, the page loads inside other sites' frames, and the follow-up redirect is a 307.

All three need to change on a permission screen used for signing in with Claude, which is in beta:

- **The button.** It becomes a `POST` form covered by the planner's cross-site request forgery (CSRF) protection, with a token tied to the session.
- **Framing.** Other sites must not be able to show the screen in a frame.
- **The redirect.** Any redirect after the form uses status 302 or 303. A 307 sends the form's contents to the client, meaning the OAuth client that asked for access.